**Checklist, please: what has to be in place before Claude can attach a file to a web form?**

With the browser toolset in Anthropic's Python and TypeScript SDKs (beta), your driver has to implement `file_upload`, and the toolset needs three settings:

1. Enable `file_upload` in `configs`, because this member is off by default.
2. Pass a file policy, the object that decides which paths may be uploaded. Python ships `BetaLocalFilePolicy`, and TypeScript ships `BetaNodeFilePolicy`. Point it at one upload directory that holds the task's files and nothing else.
3. Pass a `confirm` callable, the approval function that `file_upload` requires.

Both shipped policies check paths on the filesystem of the process running the SDK. They protect the browser only when it shares that filesystem, so a remote browser needs the setup for remote and hosted browsers.